**A skill name clash when switching Plugin versions**

Switching a Plugin in a Claude Enterprise organization's library marketplace to a version other than the served one can fail over a skill name. The conflict occurs when the new version would introduce a skill named like an existing organization skill, one that the Plugins API does not list. Reading `details.skill_name` in the error shows which name collided. Update Plugin, `POST /v1/organizations/plugins/{plugin_id}`, reports this refusal as HTTP 409 with the error code `skill_name_taken`.